**The prefix check on Claude models with preserved thinking**

The prefix check is what a Claude API request fails when a change to the system prompt, the tools, or an earlier message has made the thinking after it invalid. A failing request can get a 400 error. This applies to models with preserved thinking: Claude Fable 5.2 and 5.1, Claude Mythos 5.2 and 5.1, Claude Opus 5.6 and 5.5, Claude Sonnet 5.6 and 5.5, and Claude Haiku 5.5. To update tools, instructions, or other context safely, leave everything already sent as it was, add the update at the end of the conversation, and keep it there on later requests.